An operations team runs an infrastructure-maintenance agent on Claude Managed Agents. Approving every tool call by hand wears out the on-call engineer, yet letting everything run unchecked feels reckless.

The `auto` permission policy, added on September 10, 2026, fits between those extremes. A permission policy decides how a tool call is handled. Under `auto`, the server evaluates each agent or MCP tool call and picks one of three outcomes: it runs the call, denies it, or pauses for your approval. The engineer steps in for the calls that pause.

The decisions are visible in session events. `agent.tool_use` events and `agent.mcp_tool_use` events report how each call was evaluated in an `evaluation` field, which appears alongside `evaluated_permission`. After setting the policy to `auto`, the team can record both fields from these events to review how the server treated each call.